**One of the threads in my Claude Code project started from a totally wrong assumption. If I close it out, does its branch and PR get wiped? I'd kind of like to look at them later.**

No, the work stays put. In Claude Code Projects, a public beta feature where each task runs as its own thread, you handle a misguided thread by opening it from the **Threads** tab. From there you have two options: mark it resolved from the thread's menu, or tell it what to do instead. Whichever you choose, the thread's branch and any pull request it opened remain on GitHub until you delete them yourself.